Physically, an Agent Skill is a directory. It resides in the virtual machine (VM) where Claude operates with access to a filesystem, and it holds three sorts of material: instructions, executable code and reference materials. Its layout resembles the onboarding guide someone would prepare for a person joining a team. By using the VM environment this way, a Skill gives Claude capabilities that go beyond what prompts alone can deliver.